Lucía's dashboard shows a live tally while a Python job fetches endpoints, so results have to accumulate on the client object as they arrive.

An `asyncio.Lock` is the fallback for this case. Claude offered it in the Claude Cookbook recipe "Memory & context management with Claude Sonnet 4.6" (published May 22, 2025), a code review demo using Claude's memory tool (notes kept in files across conversations). Claude presented the lock only for when shared state is absolutely needed, such as streaming or progressive updates, and called the stateless design that returns results directly "strongly preferred".

Lucía creates the lock in `__init__`:

```python
self.responses = []
self.error_count = 0
self._lock = asyncio.Lock()
```

Inside `fetch_all()`, with `tasks` holding one fetch coroutine per endpoint, she iterates with `asyncio.as_completed(tasks)` and wraps each update in the lock:

```python
for coro in asyncio.as_completed(tasks):
    result = await coro

    async with self._lock:
        if "error" in result:
            self.error_count += 1
        else:
            self.responses.append(result)
```